# Runbook: unattended smoke test for self-hosted Claude Managed Agents

**Scope.** A job with no interactive terminal starts the Docker Compose development stack for self-hosted Claude Managed Agents and checks that an agent replies. It runs from the release's `compose` directory, where the `.env` secrets file already exists.

**Step 1: start with a clean environment.** The shell's Anthropic variables must not reach the server, so unset them for each Compose command:

```bash
env -u ANTHROPIC_BASE_URL -u ANTHROPIC_API_KEY -u ANTHROPIC_AUTH_TOKEN \
  docker compose up --build -d
```

**Step 2: gate on readiness.** The `cma-server` log prints `msg="cma-server listening"`, and the readiness endpoint gives a status the job can poll:

```bash
curl -s http://127.0.0.1:8400/cma-server/readyz
```

- `"status":"ready"`: continue.
- `"status":"degraded"` just after start: poll again, because first checks can take a few seconds.
- `degraded` that doesn't clear, or `"status":"not_ready"`: stop and troubleshoot.

**Step 3: aim `ant` at the local server.** The `ant` CLI has the opposite need from Compose. Without `ANTHROPIC_BASE_URL` and `ANTHROPIC_API_KEY`, it calls the hosted service. If the job's shell drops variables between commands, set both again for every `ant` call, using the server API key:

```bash
export ANTHROPIC_BASE_URL=http://127.0.0.1:8400
export ANTHROPIC_API_KEY=$(grep '^CMA_SERVER__API_KEY=' .env | cut -d= -f2)
```

**Step 4: exchange a message.** After creating an agent and a session, leave out `ant beta:sessions connect`, which requires an interactive terminal. Post the message with `ant beta:sessions:events send`, then fetch the answer with `ant beta:sessions:events list`.